A sample copied into a car-wash chain's loyalty-message generator names `anthropic.claude-opus-5-5`, and the developer assumed that any model in a sample must be available to every AWS account.

Being served and being open are separate matters for Claude in Amazon Bedrock. Four models on the `bedrock-mantle` endpoint are supported without being marked Open:

- Claude Opus 5.5: `anthropic.claude-opus-5-5`
- Claude Sonnet 5.5: `anthropic.claude-sonnet-5-5`
- Claude Haiku 5.5: `anthropic.claude-haiku-5-5`
- Claude Opus 5: `anthropic.claude-opus-5`

Amazon Bedrock decides access criteria for each Claude model individually. For these four, the criteria are found on the Amazon Bedrock model access page in the AWS console, at `https://console.aws.amazon.com/bedrock/home#/modelaccess`. The developer should read them there before committing to the 5.5 family or to Opus 5. A model open to all Amazon Bedrock customers, such as Claude Opus 4.8 (`anthropic.claude-opus-4-8`), is an alternative.